**Wait or investigate when task status checks fail**

Failing status checks on a long-running Model Context Protocol job (an MCP task) in Claude Code call for patience in some cases and investigation in another. Look at the MCP server's health or logs once no check has succeeded for 300 seconds, which Claude Code reports as `status requests to server '<name>' came back with errors, and none succeeded in 300s`. Simply wait while Claude Code is still trying, a state it marks with `the server rejected this task's id; asking again…` or `status requests come back with errors; retrying…`.